A developer is moving a nightly code-cleanup bot from her own Messages API loop to Managed Agents. Her old requests had a line that switched on Claude's reasoning, and she can't find where that line belongs in the agent definition.

It has no place there. In Managed Agents, thinking (the reasoning Claude does before it answers) is always on. Managed Agents sets the thinking configuration itself, and the agent definition has no `thinking` field, so she drops the setting during the move.

She still has a way to tune the behavior. Effort changes how readily and how deeply Claude thinks, and in Managed Agents it is set on the agent's model. To see that the bot is reasoning, she can watch for the `agent.thinking` event, one of the session events. That event reports that thinking took place and has no text.